**Early access before a capability becomes standard**

Developers can use experimental features and new model capabilities on Claude Platform before those join the standard API. Take a long agent loop that wants the server to hold its conversation rather than upload the full history on every turn: that capability, message threads, is one such beta feature of the Messages API. The mechanism that opens it early is a beta header, in this case `message-threads-2026-08-12`.